An accountant who relies on VoiceOver opens a text box on a slide and starts typing, but hears none of the text. Moving the cursor back through the sentence is silent too, so he has been drafting his wording elsewhere and pasting it in.

He is running into a known limitation of Claude Slides, the presentation template for Claude artifacts that is available on all plans. In Chrome versions 150 to 152, and in Claude Desktop, VoiceOver doesn't read text as you type it or move through it in a text box on a slide. The fix is to use Chrome 153 or later. Switching to Claude Desktop won't help, because it has the same problem. In the newer Chrome, he presses Return on the text box to edit and Escape or Tab to finish.